# Audit walkthrough: a screenshot-driven coding agent bound for Claude Fable 5.2

Consider a Messages API agent built on Claude Opus 4.1 that edits files, runs code, and clicks through screenshots. Four parts of its harness need inspection before it targets `claude-fable-5-2`.

## Tool declarations
Coming from Claude Opus 4.1 or earlier, the text editor, code execution, and computer use tools all move to their latest versions. The editor is declared under the name `str_replace_based_edit_tool`. Search the harness for `undo_edit` and remove whatever uses that editor command.

## The dispatcher
The dispatcher routes tool calls and decides what happens when a response ends. Two checks apply from Claude Opus 4.1 or earlier. Any exact match on a tool call's string parameter must tolerate trailing newlines. The code that inspects stop reasons must cover both `refusal` and `model_context_window_exceeded`.

## Token budgets
The steps for Claude Opus 4.6 or earlier include this agent. The same text can consume more tokens on Claude Fable 5.2, so earlier prompt counts are stale. Recount first, and then reconsider `max_tokens` and the thresholds that trigger compaction of the conversation.

## Screenshots
Images come with higher resolution and a higher token cost, another change for code from Claude Opus 4.6 or earlier. Add that cost to the budget. Find any code that rescales coordinates and update it.

## Finishing
Remove the `token-efficient-tools-2025-02-19` and `output-128k-2025-02-19` beta headers, and review the agent's prompts against current prompting best practices. The other steps for Claude Opus 4.7, 4.6, and 4.5 or earlier apply to this agent too.